# Numbers to know: Claude Platform, November 2026

Several November 2026 releases came with a figure. Each is easy to misapply without its condition.

**$8 and $40.** Claude Fable 5.2 (`claude-fable-5-2`) and Claude Mythos 5.2 (`claude-mythos-5-2`) launched on November 9, 2026 for demanding reasoning and long-horizon agentic work. Each cost $8 USD per MTok (million tokens) of input and $40 USD per MTok of output. At those rates, 3 MTok in and 0.5 MTok out comes to $24 + $20 = $44. Equal pricing did not mean equal access: Claude Mythos 5.2 required verification through an Anthropic program such as the Cyber Verification Program.

**2.5x.** Fast mode for those two models launched the same day and offered up to 2.5x faster output in Messages API requests. It was billed at premium pricing, so the $44 estimate does not describe a fast mode run.

**30 days.** Both models required 30-day data retention and were not offered under zero data retention without Anthropic's express authorization. A second data rule had no number: their thinking blocks worked only in the producing account or a linked one.

**5 minutes and 1 hour.** Message threads (beta header `message-threads-2026-08-12`, November 2, 2026) let long conversations and agent loops send only new messages, for smaller requests and a lower time to first token. The server-held thread expired 5 minutes after its last request, and deletion followed no more than 1 hour after its last use.

**1,000.** The Claude Console IP allowlist, in beta from November 5, 2026, accepted up to 1,000 IPv4 addresses, IPv6 addresses, or CIDR ranges per organization. Requests to covered services from unlisted addresses were refused, restricting where a leaked API key worked.